**Three ways to set the Claude Code advisor model**

The advisor model, which Claude consults at key moments through Claude Code's deprecated advisor tool, can be set in three ways:

- The `/advisor` command sets or changes it mid-session and saves it as the default.
- The `advisorModel` setting in a settings file configures a persistent default.
- The `--advisor` flag sets it for a single session at launch.

Whichever method is used, the advisor requires a main model that supports it.

```bash
claude --advisor opus
```